**Claude.ai and the Claude iOS app: Europe and Canada launches**

Claude.ai and the Claude iOS app reached Europe first and Canada second. Anthropic launched them in Europe in May 2024, and the Canadian launch followed in June 2024. This order and timing appeared in the evaluation data of the Claude Cookbook guide "Retrieval augmented generation," which Anthropic published on July 2, 2024.